**`message_start`, `message_delta` and `message_stop`: the message-level events**

`message_start`, `message_delta` and `message_stop` frame a streamed Claude Messages API response. `message_start` comes first and contains a `Message` object with an empty `content` array. The content blocks follow it. After the blocks, one or more `message_delta` events report top-level changes to the final `Message`. A single `message_stop` event is the last thing sent.

```sse
event: message_stop
data: {"type": "message_stop"}
```